Opening a matter, seeing all matters, changing the current one, archiving one and stepping back to practice-level work are the five jobs that Anthropic's commercial-legal plugin (claude-for-legal repository) covers with these commands:

```
/commercial-legal:matter-workspace new <slug>
/commercial-legal:matter-workspace list
/commercial-legal:matter-workspace switch <slug>
/commercial-legal:matter-workspace close <slug>
/commercial-legal:matter-workspace none
```

Opening includes a short intake and produces `matter.md`; the listing is a table showing status with the active matter flagged; stepping back leaves no matter attached. All five are subcommands of the `matter-workspace` skill.